The Claude for commerce plugin for Claude Code carries six skills in addition to its four commands. Their subjects are the architecture, prompt caching, UI as tools, trust and safety, evals, and merchant operations. A skill loads whenever a Claude Code conversation matches it. The plugin ships with Claude for commerce, the open-source blueprint for building a shopping agent and a merchant agent on Claude.